# A grading rubric for feature commits from Claude Fable 5.1

On open-ended feature requests, Claude Fable 5.1 delivers what was asked and sometimes more: repairs to nearby code, behavior nobody mentioned, or surplus test files. Anthropic's scope instruction reduces such additions substantially, with no measurable change in task success:

```text
If, while working or testing, you find a pre-existing bug, a performance concern, or behavior the task doesn't mention, don't fix, optimize or extend it in this change unless the requested behavior cannot work without it; report it as a follow-up in your summary. Where the task is ambiguous, implement the reading its wording and the surrounding code most directly support, state that assumption in your summary, and don't build for the other readings as well. Verify your work however you like; scratch scripts and quick checks need not be kept. Commit tests only where the task asks for them or this repository already keeps tests for this kind of change, sized like the neighboring test files — roughly one focused test per stated behavior — and don't turn scratch checks into additional permanent test files. This is about extras only: implement every behavior the task asks for, completely.
```

Score commits made under it with this rubric.

| Observation | Verdict |
|---|---|
| An old bug is described in the summary and left untouched. | Pass. |
| An old bug is fixed because the feature cannot work without the fix. | Pass, since this is the stated exception. |
| A slow loop is optimized in passing. | Fail, because it belonged in the follow-ups. |
| An ambiguous request is built one way, with the assumption stated. | Pass if wording and surrounding code best support that reading. |
| Two interpretations are both implemented. | Fail. |
| A scratch script was run and discarded. | Pass. |
| A scratch check became a permanent test file. | Fail. |
| Tests were committed unasked where the repository keeps none for such changes. | Fail. |
| Three stated behaviors have about three focused tests, sized like neighboring files, in a repository that tests such changes. | Pass. |
| A requested behavior is missing. | Fail, because the instruction restricts extras and never the task. |